**I thought `workspace_id` was how you pick a workspace, so I put it in every Anthropic provider block, admin one included. Problem?**

Yes. On the Claude API, an `anthropic` provider block that uses an organization-level credential, such as an `org:admin` login, can't set `workspace_id`. Remove it from the admin block.

In general `workspace_id` doesn't choose the workspace in this provider (beta). The credential does, and the provider stops if the two differ.

One exception exists from provider 0.2.0. An API key that isn't scoped to a workspace, and isn't an Admin API key, acts in whichever workspace `workspace_id` names. An Admin API key doesn't get this exception, so a block that uses one must also leave `workspace_id` out.